**Where the results and the cursor sit when listing who asked for a connector**

Code that reads which Claude Enterprise members asked for a directory connector needs two things from a successful reply: the entries and a token for fetching more. The entries arrive as an array under `data`, and the token arrives under `next_page`. Those two keys make up the top level of the JSON object that the Claude API returns with status 200 from List Connector Request Requesters, `GET /v1/organizations/connector_requests/{directory_connector_id}/requesters`. Calls to this beta endpoint return `404` without `anthropic-beta: ce-connectors-2026-09-16`. Claude Platform (Claude Console) organizations and organizations with HIPAA readiness enabled cannot use it.